An unbiased review of an implementation can be obtained two ways in Claude Code. Running `/clear` resets context and conversation history, at the cost of losing that history entirely. The other route keeps the main conversation intact while handing the review to a separate Claude instance that carries none of the conversation's assumptions, context or blind spots. Anthropic says this second route, a subagent, achieves the same fresh perspective and yields more objective feedback.